**Which skill builds the report behind the equity-research earnings command?**

The `earnings-analysis` skill. In Anthropic's anthropics/financial-services repository, Step 3 of the equity-research plugin's earnings command tells Claude to create the report with:

```
skill: "earnings-analysis"
```

The work under that step has five parts. Data collection gathers the latest filings, transcript and consensus estimates. Beat/miss analysis measures results against consensus and explains the differences. Key metrics analysis looks at revenue breakdowns, margins, guidance and forward estimates. Chart generation produces 8-12 charts, and report creation assembles an 8-12 page document. Claude reaches this step after identifying the company and quarter and confirming that the data is current.